**Writing a config check for the pause entry**

A satellite-imagery startup validates every tool definition at startup. Anton is adding the entry that lets Claude hold off until a slow tile-stitching job returns, and his validator needs the exact shape.

That entry is the wait tool, part of async tools in the Claude API. It has four fields:

* `type` is always `wait_20261101`.
* `name` is always `wait`.
* `max_wait_seconds` is optional. It's the longest that one wait can last, as an integer number of seconds from `1` to `86400`.
* `cache_control` is optional and works as on any tool.

```json
{ "type": "wait_20261101", "name": "wait", "max_wait_seconds": 900 }
```

His validator can therefore reject `0`, `90.5`, and `100000`. The API tells Claude the value of `max_wait_seconds` but doesn't enforce it, so Anton's application applies the 900-second limit itself.